**Q: Our support agent on Claude Opus 5.6 replies too slowly. I assume the only fix is swapping to another model?**

There's a step before that: lower the effort level. Reducing effort is the first adjustment for getting faster replies from a Claude customer support agent, and it lets you stay on Claude Opus 5.6, the recommended starting point for balancing cost, accuracy and response time.

Check the response time again after that change. Retrieval-augmented generation (RAG), tool use or long prompts may still make replies too slow. In that case, try Claude Haiku 5.5, which is fastest at `low` effort. So the order is effort first, model switch second.